A property-management company has a Python service in which an agent drafts maintenance schedules. A manager wants one building's job, started with a $1.25 limit, to be allowed up to five dollars, and the developer is unsure whether to write 5, 5.00 or 500.

On Claude Managed Agents (beta), that limit is the session budget, and the Python SDK changes it through `client.beta.sessions.update`:

```python
updated_session = client.beta.sessions.update(
    session.id,
    budget={
        "type": "limit",
        "max_list_cost": {"amount": "500", "currency": "USD"},
    },
)
print(updated_session.budget.max_list_cost.amount)  # 500
```

`amount` is a string holding a whole number of US cents, which makes `"500"` equal to $5. Writing `"5"` would mean five cents, and decimal forms such as `"5.00"` are rejected. Reading `updated_session.budget.max_list_cost.amount` gives back `500`. The update succeeds provided the new cap is strictly greater than what the session has already consumed at list rates.